**Allowed hosts, Methods, and Path prefixes on a Claude Tag connection**

**Allowed hosts**, **Methods**, and **Path prefixes** are the settings to check on a Claude Tag federated connection when Claude's requests arrive with no token and no allowed domain entry covers the host. A request that the connection doesn't cover still goes out if the channel's environment allows the host, and in that case it carries no token.